**Is there a Claude plugin that can look at what people are saying on Twitter and then help me write posts that fit in?**

Yes. X Content Intelligence, a plugin listed in the Claude marketplace, covers both halves of that job. On the research side, it scrapes X (Twitter) for insights and analyzes the trends and tone of a community. On the writing side, it generates content that matches what it found. The listing names three kinds of output: posts, replies and content calendars. Its listing also states that the plugin is "Powered by Apify." If your goal is to study a community on X first and then draft material in keeping with it, X Content Intelligence is described as doing that sequence.